A data engineer at an energy firm is building a pipeline for sensor readings that arrive continuously. He needs somewhere to run it, hookups for where the events come from and where they land, a way to start and stop the jobs, help when something misbehaves, and a sense of how big the setup should be.

The `mongodb-atlas-stream-processing` skill in the MongoDB (Self-Managed MCP) plugin manages MongoDB Atlas Stream Processing (ASP) workflows. It handles five areas that match his needs: workspace provisioning, data source/sink connections, processor lifecycle operations, debugging diagnostics, and tier sizing. The engineer gets the skill by adding the MongoDB (Self-Managed MCP) plugin from the Claude marketplace, where `mongodb-atlas-stream-processing` is one of the seven skills included.